At a company that offers a public question-and-answer bot, the security engineer only learns about harmful requests after Claude has already received them. She wants a checkpoint earlier in the flow, so that every message from the public is inspected first.

Anthropic suggests an advanced safeguard for Claude API deployments that does this: run a moderation API against all end-user prompts before they are sent to Claude, to ensure they are not harmful. A moderation API is a service that checks text and marks it when it is harmful.

Two details shape her design. The check covers all end-user prompts, not a sample, and it happens before the call to Claude. Her application therefore sends each prompt to the moderation API first and forwards it to Claude after confirming that it is not harmful. Anthropic's default real-time safeguards on API inputs and outputs still run as well.